**Teams that both sell and buy**

A legal team acting as vendor on some deals and customer on others can keep two playbooks side by side in one configuration. Before reading a playbook, the review skills determine which side the contract falls on. Choosing both during setup of Anthropic's claude-for-legal Commercial Counsel plugin produces the sales-side playbook first, and the purchasing-side one comes from a second run of the setup interview:

```
/commercial-legal:cold-start-interview --side purchasing
```